# How to give a Claude Tag channel the environment it needs

Claude Tag runs each Slack request in a session, and each session runs on an environment. A channel's sessions use the environment or runner pool set on the nearest scope (such as the channel or its workspace) or by a matching channel rule. With none of those set, they fall back to the organization's default environment.

These steps apply when a channel needs a particular environment, or when Claude posts "That environment or repo isn't configured for Claude Code. Check claude.ai/code and try again." That message means the environment pinned on the scope isn't set up.

1. Look for the environment in the scope's environment picker. The picker lists only environments scoped to the organization.
2. If it is missing, open the **Cloud environments** page in admin settings (`claude.ai/admin-settings`) and create it as an organization-shared environment. Do not create it at `claude.ai/code`, even though the error mentions that address. Environments made there belong to your individual account and never show up in the picker.
3. Pin the environment on the scope.
4. Start a new thread and mention Claude. If the fix worked, that thread's session runs on the pinned environment.

An environment's setup script can still stop the start. The message in that case is:

> Session failed to start: the environment's setup script exited with an error. Fix the setup script in your environment settings, then mention Claude in this thread to retry.

Every session in the scope runs that same script at start, so correct the script on the environment the scope uses first, and only then mention Claude in the thread.